Pizza orders taken by chat began failing with 400s the day the shop's developer moved to Claude Sonnet 5.5. He had swapped the thinking type `"disabled"` for `"between_tools"`, which takes its place on that model, and left `block_binding` in the request so that edited histories would lose reasoning instead of failing.

Claude Sonnet 5.5 rejects that pair: `"between_tools"` together with `block_binding` is a 400. In this mode, then, there is no `drop_block`, the behavior that discards a thinking block whose preceding conversation has changed.

Remove `block_binding` from these requests. Visibility survives: on a request that gets no error, the preserved-thinking beta header alone still lists the blocks that failed the check as `thinking_mismatch_allowed`. To stop the mismatches, keep the history append-only or strip thinking blocks from the edited turn on.